Daniel is converting an old shell script into a small TypeScript tool. The script does three things against a Claude Platform beta API: it pulls a queue of records, opens one by ID and sends a reply to it. He needs the typed method for each step.

The records are compliance review cases, and the Anthropic TypeScript SDK groups them in beta under `client.beta.compliance.review.cases`. Pulling the queue is `list({ ...params })`, which calls GET /v1/compliance/review/cases and returns a `BetaComplianceReviewCasesPageCursor`. Opening one is `retrieve(caseID, { ...params })`, which calls GET /v1/compliance/review/cases/{case_id}. Replying is `respond(caseID, { ...params })`, which calls POST /v1/compliance/review/cases/{case_id}/respond. Both `retrieve` and `respond` return a `BetaComplianceReviewCase`.

```ts
// client: the SDK client; params: each call's request parameters
const cases = await client.beta.compliance.review.cases.list({ ...params });
const one = await client.beta.compliance.review.cases.retrieve(caseID, { ...params });
const answered = await client.beta.compliance.review.cases.respond(caseID, { ...params });
```